Customer-inquiry-intake, a skill in the Claude for Manufacturing plugin, instructs Claude to keep two separate registers for a customer's request for quotation (RFQ): one for what was never stated and one for what was stated two different ways. It also has Claude check manufacturability, meaning whether the plant can actually build the request, before the customer is asked anything. A hard disqualifier stops the sequence at that check. If there is none, Claude drafts the questions back to the customer as a sendable email, not a checklist.